**Q: I'm new to Zoom's APIs. How does my app ask someone to become a user's contact in Zoom Team Chat?**

Send a new contact invitation. The Team Chat reference in the `rest-api` skill of the partner-built Zoom plugin for Claude (repository anthropics/knowledge-work-plugins) lists exactly one operation under the Zoom Team Chat API's Invitations tag, and it does this job:

```
POST /chat/users/{userId}/invitations
```

Its summary is "Send new contact invitation" and its operation ID is `sendNewContactInvitation`. The path is relative to the base URL `https://api.zoom.us/v2`. Scope names are defined per operation and are frequently granular, so the reference advises checking the Zoom API Hub operation page for the exact scopes before implementation.